**Reviewing and deciding requests for a higher spend limit through the Claude API**

An organization that wants to see requests for a higher spend limit and act on them programmatically has four operations available in the Claude API: listing the requests, retrieving one of them, approving a pending one and denying a pending one. Every one of these calls starts from the base path `/v1/organizations/spend_limit_increase_requests`, and all but the list call add a `{spend_limit_increase_request_id}` segment. Together they form the beta organization resource called Spend Limit Increase Requests.